Running out of advisor calls doesn't stop an agent on the Claude Messages API. The executor model receives the block below from the beta advisor tool and keeps working with no additional guidance:

```json
{
  "type": "advisor_tool_result",
  "tool_use_id": "srvtoolu_abc123",
  "content": {
    "type": "advisor_tool_result_error",
    "error_code": "max_uses_exceeded"
  }
}
```

The allowance it exhausted is `max_uses`, counted per turn rather than across the conversation. Under Resumable Messages (beta), resuming with a resumption token makes the allowance apply to each request, so such a turn may go over the number you set.